MCP Apps is the open-source extension to the Model Context Protocol (MCP) that powers interactive apps. It is the technology for developers to learn when building an interactive connector, a connector that displays a live interface inside a Claude conversation instead of returning only text. A developer building their own interactive connector must meet additional design, security and testing requirements.